The reader of a memory store's description is the model, not a colleague browsing the workspace. Claude Managed Agents passes that text to the agent to explain what the store (a public beta collection of persistent text documents) contains, so it should be phrased with the agent in mind. In Python the text is supplied together with a name in `client.beta.memory_stores.create`, which returns an object whose `id` has the `memstore_` prefix:

```python
store = client.beta.memory_stores.create(
    name="Style Rules",
    description="Formatting conventions to follow when writing reports.",
)
```